**Reporting vulnerabilities upstream: Anthropic's standard**

People who scan code, whether their own dependencies, open-source projects or vendor products, often find bugs that someone else has to fix. Sending such a finding to the project or vendor responsible is called reporting upstream. Anthropic's article "Preparing your security program for AI-accelerated offense" sets one condition on doing so: a report should go out only when a human has verified it and is willing to put their name on it. The article gives the background. Open-source maintainers already receive large volumes of low-quality automated reports, and many have started ignoring anything that looks AI-generated.

Anthropic turns that condition into six rules:

1. State the bug and its impact in plain language.
2. Walk through the code path.
3. Provide a working reproduction.
4. Include a proposed patch.
5. Disclose AI involvement upfront.
6. Defer to the maintainer's judgment.

The first two rules govern how the bug is explained. Under the first, the opening paragraph has to be enough for a maintainer to understand what is wrong and why it matters, and the maintainer should not need to run anything to get there.

The second rule asks for three locations in the code: the place where the input enters, the place where it is mishandled, and the place where the consequence occurs. Anthropic singles out this walkthrough as "the part that distinguishes a real finding from a pattern match."